**What the Clear button does in Cowork monitoring**

*Q: Clear under Monitoring. What does it wipe?*

The **Clear** button under **Monitoring** in **Organization settings > Data and privacy** removes the Cowork collector settings, meaning the configuration for your OpenTelemetry collector. If your organization's settings show the **Content capture** checkboxes, it removes that selection as well.

New chats and new cloud sessions then send no events. Sessions on a user's computer lag behind: new Cowork sessions there stop sending only once Claude Desktop has loaded the change, and until then they can still send events to the removed collector. Sessions and chats that had already started can also keep sending events.